**`partial` and `partialReason` in plugin eval results**

`partial` and `partialReason` are fields in the JSON result of Claude Code's `claude plugin eval`. When the suite didn't finish, `partial` is `true` and `partialReason` holds one of three values: `cost_ceiling`, `interrupted` or `auth_failed`. Leave such results out of trend charts.

```bash
claude plugin eval . --json results.json
jq '.partial, .partialReason' results.json
```